Yusuf is connecting Claude Code to his company's ticketing system through an MCP server that signs users in with OAuth. Sign-in never gets going, because the standard lookup of the authorization server's metadata fails. He knows the address where that metadata is actually published.

Claude Code 2.1.69 (March 5, 2026) added a config option for MCP servers that covers this case: `oauth.authServerMetadataUrl`. It specifies a custom OAuth metadata discovery URL for use when standard discovery fails.

Yusuf adds `oauth.authServerMetadataUrl` to the configuration of the ticketing MCP server and gives it the address of his authorization server's metadata. The option is meant for servers where standard discovery fails, so his other MCP servers, which already sign in normally, need no change. Running `claude --version` confirms that his installation is 2.1.69 or later.